A catering company's planning assistant normally drafts wedding menus. For one corporate client, the developer needs different instructions for a single job. She has been editing the saved configuration, running the job and editing it back, which affects anyone else who starts a job in between.

Claude Managed Agents (beta) lets a session override its agent, the saved configuration that it runs from. On `client.beta.sessions.create`, she passes `agent` in this Python form:

```python
agent={
    "type": "agent_with_overrides",
    "id": "agent_abc123",
    "system": "Plan lunch menus for office events.",
}
```

Besides `type` and `id`, the object takes the optional fields `version`, `model`, `system`, `tools`, `mcp_servers` and `skills`. The override fields that she supplies apply to this session only, so the wedding prompt on the saved agent is never touched.